`domain_read_only` is an error code of Delete Bundle Domain, the beta Claude API method that deletes a Claude Tag Bundle Domain. It means that the Bundle Domain is read-only, and it comes with HTTP status 400. The code is found in the response body as the value of `error.details.error_code`.